# Worked example: counting hourly run limits for Claude Code scheduled tasks

Priya has four cloud scheduled tasks in Claude Code (research preview) on one account. Each way of starting a run has an hourly limit, and none of these limits has overage.

**One busy task.** Within an hour, her deploy script fires task A through its API trigger, an HTTP POST to the task's own endpoint, 26 times. She also clicks **Run now** four times. Each task allows 30 starts per hour in a single count shared by **Run now**, API fires, and setting a one-off task to run again. Task A has reached 30, so her next **Run now** or API fire on it fails until the limit resets.

**API fires across the account.** Tasks B and C receive 30 fires each, and task D receives 14. The account total is 26 + 30 + 30 + 14 = 100, which is the hourly account limit for API fires. Another fire at task D fails even though D has used only 14 of its 30.

**Run now on task D.** This still works. **Run now** and setting a one-off task to run again share their own account limit of 100 per hour, counted separately from API fires, and she has used four.

**Scheduled runs.** Runs started by a schedule, including one-off runs, have an account limit of 100 per hour. A run over that limit waits for the reset instead of failing.

These counts are separate from subscription usage. Her runs also draw down the subscription as interactive sessions do, and claude.ai/settings/usage shows current consumption.